**Q: I'm new to eval hill-climbing with the claude-api skill. If I have the full report viewer, what do I actually get from it, and where does it go?**

The full viewer is the script `build-report.mjs`. It writes one self-contained file, `report.html`, into the flow directory `.claude/hillclimb/<flow>/`, the folder that records every round of your `/claude-api hillclimb` run. The page has four parts: an exec-summary table, trend charts, a side-by-side transcript comparison, and the per-round diffs. The table and charts show how the numbers moved across rounds, the comparison lets you read transcripts next to each other, and the diffs show what was changed in each round.